**Reading an agent's write configuration in Terraform**

Two values describe the `write` configuration of a Claude Managed Agents agent when Terraform reads it: a Boolean named `enabled`, and the policy for tool execution, named `permission_policy`. Each is read-only in the `anthropic_beta_agent` data source, part of the Anthropic Terraform provider, which is beta pre-release software. No other attributes sit at that level. The block that holds the pair is reached by this path:

```
tools.agent_toolset_20260401.configs.write
```